**I'm new to Claude Tag and set up a scheduled task I no longer need. How do I get rid of it, and is pausing the same thing?**

Claude Tag calls that a routine, and there are two ways to delete one. You can ask Claude to delete it in the Slack channel or direct message where it was set up, or an Owner can delete a channel's routine from the **Scheduled work** tab. Either way, both the routine and the sessions it ran are deleted, and Claude keeps responding in the conversation.

Pausing is different. A routine that is paused there, or disabled from the channel, stays on record, so choose that when you only want it to stop running.